An Owner at a kitchen-cabinet maker closed a browser tab too early and lost the secret string that the engineer's deployment needs to attach to claude.ai. Reopening the page doesn't reveal it.

That string is the connect token of a Claude Enterprise MCP tunnel, and claude.ai shows it a single time. To get a usable one, the Owner opens the tunnel's page, finds **Connect tokens**, and clicks **Create connect token**. The form takes a name and a lifetime, selected under **Expires in**. This time the Owner copies the token right away and records when it expires.

The token is sensitive: any tunnel client that connects with it can receive any request for the tunnel. The Owner therefore sends it to the engineer through the organization's secrets manager.